Each frame that reaches Hana's thumbnail generator for online lectures comes as a single pointer, and she has to find its size, its pixel data and whether the picture is turned sideways.

With the Zoom Video SDK for Linux, that pointer is a `YUVRawDataI420` frame, delivered to the `onRawDataFrameReceived` callback. According to the Zoom plugin's Linux guide in anthropics/knowledge-work-plugins, the frame exposes its dimensions, separate Y, U and V buffers, and an optional alpha buffer:

```cpp
int width = data->GetStreamWidth();
int height = data->GetStreamHeight();

char* yBuffer = data->GetYBuffer();
char* uBuffer = data->GetUBuffer();
char* vBuffer = data->GetVBuffer();
char* alphaBuffer = data->GetAlphaBuffer(); // Optional

unsigned long long timestamp = data->GetTimeStamp();
int rotation = data->GetRotation(); // 0, 90, 180, 270
bool isLimited = data->IsLimitedI420();
```

`GetRotation()` answers her sideways question with 0, 90, 180 or 270. `GetTimeStamp()` returns the frame's timestamp, and `IsLimitedI420()` returns a bool.